The office network at Graham's architecture studio flickers, and his Zoom event listener should come back by itself. It should also stay off when he shuts it down on purpose.

`ZoomWebSocketClient`, the example class in the partner-built Zoom plugin's WebSocket connection reference (Anthropic's knowledge-work-plugins repository), tells the two cases apart by close code. Its `close` handler reconnects on anything other than 1000:

```javascript
if (code !== 1000) {
  this.reconnect();
}
```

Retries use exponential backoff, a wait that doubles with each attempt:

```javascript
reconnect() {
  const delay = Math.min(1000 * Math.pow(2, this.reconnectAttempts), 30000);
  this.reconnectAttempts++;
  console.log(`Reconnecting in ${delay}ms...`);
  setTimeout(() => this.connect(), delay);
}
```

The first delay is 1 second and the cap is 30 seconds. Deliberate closes in `disconnect()` and `refreshToken()` call `this.ws?.close(1000)`, so they do not trigger the automatic reconnect.